**Where's the actual reply text inside an AssistantMessage from the hosted Claude Agent SDK server?**

It sits in the `text` field of a block within `content`, which is a list of blocks rather than a single string. As streamed by the Python server in the Claude Cookbook "Hosting your agent" notebook (May 22, 2026), an `AssistantMessage` has these fields: `content`, `model`, `parent_tool_use_id`, `error` and `usage`, along with `type`. A shortened example from the notebook's run:

```json
{"content": [{"text": "Sure! Here's a summary of our conversation so far: ..."}],
 "model": "claude-sonnet-4-6",
 "parent_tool_use_id": null,
 "error": null,
 "usage": {"input_tokens": 7108, "output_tokens": 0},
 "type": "AssistantMessage"}
```

Not every block has `text`. In the same run, an earlier `AssistantMessage` held a block with `thinking` and `signature` instead, so pick out the blocks that contain `text`.